**Comment mode in Claude Slides and Claude Design**

Comment mode is the state in which the next thing you choose on a deck or a design gets a comment. To turn it on from the keyboard, put focus on "Comment" in the header of the artifact panel and press Return or Space (Enter or Space on Windows). Two things change right away: focus moves into the artifact, and the button is renamed "Done commenting." The mode is for decks and designs only, and adding a comment isn't possible with view-only access.